Before a committee meeting, an associate needs two things: a table of the portfolio to look at now, and spreadsheet formulas that she can refresh later. She asks a colleague which tools Claude would have for each.

Her colleague points to the Lumonic plugin for Claude, which connects Claude to permission-aware portfolio monitoring and reporting data. Its marketplace listing includes building portfolio tables and generating refreshable Excel formulas among its uses, and it provides two tools on each side.

The table-view tools are:

```
views_table_query_guide
views_render_table
```

The Excel tools are:

```
excel_functions_list
excel_formulas_validate
```

The prefixes keep them apart: `views_` marks the pair for table views and `excel_` marks the pair for Excel. Claude can reach only the Lumonic workspaces and data available to the authenticated user, in this case the associate.